**Zoom Scribe batch jobs that queue and never finish**

Batch jobs that sit in the queue without completing point to storage auth, URI or webhook problems, says the Scribe runbook of the Zoom plugin for Claude. The things to verify are whether the batch input/output URIs are valid, whether AWS or pre-signed access is correctly set for S3 mode, and whether the webhook URL is public HTTPS when notifications are expected. A related check covers fast mode, where the file URL or upload path has to resolve. Together these make up the runbook's step titled "Confirm Storage / Webhook Inputs."